A finance-minded platform engineer worries that editing the instructions sent to a model could raise the bill without any test noticing. Base44, a vibe-coding platform, had that gap, according to Anthropic's July 2026 customer story. Its evals, the tests it runs on each new Claude model, measured latency, cost, and build errors, but the team wasn't testing for cache hits, the cases where a request is able to use the cache. This mattered because a prompt change can break the cache, and at the scale of millions of users that drives up cost. The gap surfaced while Claude Fable 5 was rebuilding Base44's system prompt: the model flagged the missing test as a blind spot in Base44's own evals and corrected it.